Matching Claude Enterprise custom roles by name is fragile when Anthropic provisioned the role. The name returned by the Admin API may not equal the label that claude.ai displays, so text copied from the settings screen can fail to match. Anthropic might also rename the role later. A configuration file or database column that tracks a role should therefore hold the role's `id`, a string such as `rbac_role_01CdEfGhIjKlMnOpQrStUv`. When a readable name is wanted for a report, it is taken from the `display_name` field of the role object.